Before each quarterly client meeting, a small consultancy runs a script that sends Claude Opus 5.6 two large files separated by a row of dashes. File names are dropped along the way, so the prompt never says which text is which.

A multidocument XML structure replaces the dashes. One outer `<documents>` tag holds a `<document index="n">` element for every file. Inside each element, `<source>` names the file, further subtags can carry other metadata, and `<document_content>` holds the text. The request follows the closing `</documents>` tag, so the long material sits above the query, the recommended order for inputs of 20k+ tokens.

```xml
<documents>
  <document index="1">
    <source>annual_report_2023.pdf</source>
    <document_content>
      {{ANNUAL_REPORT}}
    </document_content>
  </document>
  <document index="2">
    <source>competitor_analysis_q2.xlsx</source>
    <document_content>
      {{COMPETITOR_ANALYSIS}}
    </document_content>
  </document>
</documents>

Analyze the annual report and competitor analysis. Identify strategic advantages and recommend Q3 focus areas.
```

The double-brace placeholders mark where the script inserts each file's contents.